**I updated Claude Code, so shouldn't it have cleaned up the bad model name I saved a while back? It keeps coming back.**

Updating doesn't repair it. Before v2.1.200, Claude Code saved an unrecognized model string and then failed on the next request with "There's an issue with the selected model". Later versions can refuse such a switch up front with the "is not a recognized model id" error, but that check leaves a model value saved before v2.1.200 as it is.

When a stale value keeps returning, you have to delete it yourself. Go through the locations where a Claude Code model can be set and remove the old string from the one that holds it.